**Q: I'm new to all this. Day to day, what would my assistant be able to do with messages and calls if I hooked up the Inkbox plugin?**

The Inkbox listing in the Claude marketplace describes several everyday activities. On email, the assistant reads from and sends out of its own inbox, and it keeps its threads organized. On messaging, it handles its own text and iMessage conversations. For phone calls, it reviews the call history and transcripts. That last part is read-only: the assistant can look back at calls that already took place, but Inkbox does not let it place, answer or end a call. The listing also says the assistant does these things only when you ask it to.